**Q: My sense is that the Claude Security plugin's Early Reachability Audit cares more about where a bug lives than what kind of bug it is. Have I understood it?**

Yes, that is the idea the audit rests on. In its words, "A bug's consequence is set less by the bug than by where it sits." It contrasts two placements of one defect. In a handler that an unauthenticated attacker can drive with one unsolicited message, the defect is critical. In code reachable only by an authenticated peer deep in an established session, the same defect is minor. This is why the audit, stage 2 of the plugin's attack-surface-analysis skill, maps the sensitive or complex code that can be reached early instead of searching for particular bugs.